While prototyping a recipe-planning tool on his laptop, a Go developer pastes his secret key into `main.go`, then deletes it before each commit and pastes it back afterwards. He would like the program to find credentials without that routine.

The Anthropic Go SDK (`github.com/anthropics/anthropic-sdk-go/v2`) does this by default. A client built with no arguments resolves credentials from the environment:

```go
client := anthropic.NewClient()
ctx := context.Background()
```

It can use the `ANTHROPIC_API_KEY` variable, the `ANTHROPIC_AUTH_TOKEN` variable, or a profile created by running `ant auth login` with Anthropic's `ant` CLI. He sets up any one of the three and removes the key from the code.

This no-argument form is the preferred choice for local development, and hardcoding a key is discouraged. The resulting client serves Claude Managed Agents calls such as `client.Beta.Agents.New` and `client.Beta.Sessions.New`.